After a prototype on the Claude API went well, a furniture retailer's infrastructure group asked Lucía to move her assembly-instructions assistant to a cloud vendor, without saying which one. She worries about losing the part that shows shoppers the instruction step behind each answer.

That part is citations, the Claude Platform feature that returns the exact passages supporting each claim. Beyond the Claude API, citations can be used through the Messages API in three cloud families:

- **AWS:** Amazon Bedrock, Amazon Bedrock (bedrock-runtime) and Claude Platform on AWS.
- **Google Cloud:** Claude Models on Google Cloud (Anthropic managed) and Claude Models on Google Cloud (Google managed).
- **Microsoft:** Microsoft Foundry.

On each of these, the status is Available for all models. Lucía keeps the assistant on the Messages API with `citations` enabled on each `document` block, because citations are not available in Claude Managed Agents.